The Helm setup for MCP tunnels in Claude Enterprise deploys the tunnel stack on Kubernetes, and the Docker Compose setup deploys it on a Linux host. Each one includes a test tool call. The choice carries into later upgrades: unless a step says otherwise, Helm commands use `values.yaml` and the name `mcp-tunnel`, while Docker Compose commands run in the install's deployment directory. Teams that deploy with Argo CD or `kubectl apply`, including Kustomize, follow the Helm instructions wherever their tool has none of its own.